**Pull request description: resend one error code, stop on the rest**

This Python change decides when our Claude Tag API client resends a failed Bundle request. The API is a beta for Claude Enterprise organizations only, and each call sends `anthropic-beta: experimental-claude-tag-2026-10-21`. A Bundle stores credentials and domain entries, which are the entries that allow or block hosts.

```python
def next_step(body):
    details = body.get("error", {}).get("details") or {}
    code = details.get("error_code")
    if code == "create_outcome_unknown":
        return "resend"
    print("stopped:", code, "request_id:", body.get("request_id"))
    return "stop"
```

**Why `create_outcome_unknown` is resent.** It arrives with status `503` when the API couldn't confirm that it added a credential. The message reads "the credential may or may not have been stored; send the request again, which adds no duplicate", so a second attempt can't leave the Bundle with two copies.

**Why a full Bundle stops the job.** `credential_limit_exceeded` has status `400` and means that the Bundle holds as many credentials as it can. A person has to delete a credential first or choose another Bundle.

**Why the domain codes stop the job.** `domain_read_only`, `domain_limit_exceeded`, and `credential_host_restricted` on a domain entry all return `400`. The only domain error with `409` is `domain_already_exists`. Each has its own remedy, so the function logs the code instead of the status alone. A response may carry no code, which is why `details` is read defensively.

**Why `request_id` is logged.** It comes in the response body, and it belongs in any message that we send to support about the failure.